**Eight Terraform resource types for Claude Managed Agents**

`anthropic_beta_agent`, `anthropic_beta_environment`, `anthropic_beta_vault`, `anthropic_beta_vault_credential`, `anthropic_skill`, `anthropic_beta_memory_store`, `anthropic_beta_memory` and `anthropic_beta_deployment` are resource types in the Anthropic Terraform provider. Together they configure Claude Managed Agents, and whatever they create lands in the workspace that the provider acts in. Each object is created a single time and persists from one session to the next. The seven types with `beta_` in their names call beta APIs.